"Agents you can coach: how Asana builds human-agent teams with Claude," an Anthropic article dated September 29, 2026, recommends three practices for keeping agent work visible. The first is to bring agents in where the team reviews work, so the request, the agent's steps and the results are in one place. The second is to make agent work visibly agent work, so people know an AI agent rather than a human colleague is doing it. The third is to enable reviewers to coach the agent's work, which Asana's agents support by posting their plan and steps in the shared task.